**Q: I've got the Linear × Claude Managed Agents quickstart on my machine and I'm a bit lost. What creates the agent, and what starts the server?**

Two commands do these jobs, from the `managed-agents/linear` directory of anthropics/claude-quickstarts:

```bash
ant apply --yes agents environments
bun run dev
```

The first provisions the agent and needs version 2.0 or later of the `ant` CLI. It creates the agent from `agents/linear-assistant.md` and the environment from `environments/linear-assistant.yaml`, then records their IDs in `claude-lock.json`, which `src/resources.ts` reads. If you run it again after editing those files, it pushes the edits onto the same resources. The second command, `bun run dev`, runs the bridge server.